A validation rule that rejects any user-day with connector calls but no distinct connectors would flag legitimate Claude Enterprise Analytics API records dated before December 14, 2026. On those dates, most connector use in Cowork sessions hosted in Anthropic-managed cloud environments is missing from the distinct count, and the history is not restated. An organization with such sessions can see the number climb on December 14 while actual use holds steady, so totals should not be compared across that day. The user activity field is `distinct_connectors_used_count`, present in both `cowork_metrics` and `chat_cowork_unified_metrics.sessions`.